Each experiment on a Claude-powered birdsong-log summarizer has left something different behind: a CSV from one run, console output from another, a few pasted chats from a third. Comparing two attempts means reconciling formats by hand.

The default layout of the eval hill-climbing loop for Claude apps (`/claude-api hillclimb`) gives each variant of the app its own directory. The unchanged starting point goes in `baseline/`, and later rounds go in `v1/`, `v2/` and so on. All of them hold the same three outputs:

```
v2/
  results.jsonl
  summary.json
  traces/
```

`results.jsonl` has one JSON object for every (case, rep) pair, where a rep is one repeated run of a case. `summary.json` is the header for that variant. `traces/` holds the full transcripts. The report generator reads this tree directly, so these names must be used exactly.